# Design note: what `name` means on three MCP objects

Several objects in the Model Context Protocol (MCP) schema, version 2026-07-28, have a field called `name`. A client that displays them needs a different rule for each.

## `ResourceTemplate`

This object describes resources available on a server and is delivered in the `resourceTemplates` array of a `resources/templates/list` result. `name` is one of its two required fields, next to `uriTemplate`. The optional fields are `title`, `description`, `mimeType`, `icons`, `annotations` and `_meta`. Here `name` is the programmatic or logical identifier, and the human-facing text belongs in `title`. The client should show `name` only when `title` was not provided.

## `Tool`

Tools add a step before that fallback. If `title` is missing and `annotations.title` is present, the client should give `annotations.title` precedence over `name`. This is the one exception to the rule that `name` stands in for a missing `title`, so the extra lookup doesn't apply to a resource template.

## `Root`

A `Root` represents a root directory or file that the server can operate on, and it is deprecated as of protocol version 2026-07-28. Its fields are a required `uri`, an optional `name` and an optional `_meta`; it has no `title`. Its `name` is itself the human-readable identifier, useful for display or for referencing the root in other parts of the application.

```json
{
  "uri": "file:///home/user/projects/myproject",
  "name": "My Project"
}
```

## Summary

| Object | Text to display |
|---|---|
| `ResourceTemplate` | `title`, otherwise `name` |
| `Tool` | `title`, otherwise `annotations.title`, otherwise `name` |
| `Root` (deprecated) | `name`, which may be absent |